Piling new text onto old instructions instead of updating them, supplying more context than a task calls for, and putting every job on the biggest model at the highest effort level (how long the model thinks before answering) are among the most common mistakes with scheduled agents. They matter because such agents run daily, observed or not, and the waste accumulates in cost and reliability. That assessment comes from Anthropic Japan business development representative Shahboz Ibragimov, in his October 16, 2026 post on Claude Managed Agents.